Dynamic workflows (beta), in which an agent writes a script that starts many agents, affect rollback on a self-hosted Claude Managed Agents server. Once the first workflow run has happened, releases that predate dynamic workflows can't start on your database, and a failed run counts too. Going back to such a release means restoring a backup taken before that run and losing the changes made afterward. Turning off dynamic workflows prevents a first run from happening.